**Disabling an MCP tool from Terraform**

Turning off one tool of a Model Context Protocol (MCP) server works in Terraform as it does in JSON: omit `default_config` and mark the tool `enabled = false`. The HCL below disables `delete_repository` and leaves the server's other tools enabled for a Claude Managed Agents (beta) agent.

```hcl
tools = [
  {
    mcp_toolset = {
      mcp_server_name = "github"
      configs = [
        { name = "delete_repository", enabled = false },
      ]
    }
  },
]
```

With the Terraform provider, this block is the `tools` argument of an `anthropic_beta_agent` resource.